**A response key with no matching Go field**

*The Claude API sent back a property I want, but `message.MyField` won't compile because the Anthropic Go SDK's struct has nothing by that name. Is a second `json.Unmarshal` into my own type the only way?*

No. Response structs in the Anthropic Go SDK keep properties they don't define in a map called `JSON.ExtraFields`. Index that map with the property's name and call `Raw()`, which returns that property's raw JSON as a string:

```go
message, err := client.Messages.New(context.TODO(), anthropic.MessageNewParams{
	MaxTokens: 1024,
	Messages: []anthropic.MessageParam{
		anthropic.NewUserMessage(anthropic.NewTextBlock("What is a quaternion?")),
	},
	Model: anthropic.ModelClaudeOpus5_6,
})
if err != nil {
	panic(err)
}
fmt.Println(message.JSON.ExtraFields["my_field"].Raw())
```

Swap `my_field` for the key you need. Here `message` comes from `client.Messages.New()`, which is one example of a response struct; the same lookup applies to the others.